The Elixir LS plugin for Claude Code has a prerequisite: both Elixir and Erlang must be installed. ElixirLS, the language server that the plugin integrates with Claude Code, can be installed in three ways. It is available through Nix, it can be built from source, or it can be installed via Homebrew with this command:

```
brew install elixir-ls
```